`browserState` is the constructor option that supplies the required state report for a TypeScript driver of Claude's beta browser toolset. It is a function passed to `super()` that returns every open tab and the changes since the last report. A subclass of `BetaAbstractBrowserToolset20260801` can take its remaining options as `Omit<BetaBrowserToolsetOptions, "browserState">` and spread them in. `Backend` is your own browser automation wrapper.

```typescript
constructor(
  private backend: Backend,
  options: Omit<BetaBrowserToolsetOptions, "browserState"> = {}
) {
  super({
    ...options,
    browserState: () => ({
      tabs: backend.tabs().map((tab) => ({
        tab_id: tab.id,
        title: tab.title,
        url: tab.url,
        active: tab.id === backend.active
      })),
      state_changes: backend.drainChanges()
    })
  });
}
```